Broken join behavior is what a demo should expect if it defines only one generic role, according to the Zoom plugin's Cobrowse 5-Minute Preflight Runbook. Starting a session and joining one belong to different parties: whoever starts it holds the customer role with `role_type=1`, and whoever joins holds the agent role with `role_type=2`. This split is the two-role model of Zoom Cobrowse.